A bike rental shop's Python chatbot resends its whole message list on each turn, and the requests keep growing. Message threads, a beta Claude Messages API feature, keep the conversation on the server briefly so later requests carry only new messages. The Python SDK (`anthropic` 2.2.0 or later) wraps them in a helper:

```python
import anthropic

client = anthropic.Anthropic()

thread = client.beta.messages.thread(
    model="claude-opus-5-6",
    max_tokens=16000,
    system="You help customers rent bikes.",
)

thread.send({"role": "user", "content": "Do you rent e-bikes?"})
reply = thread.send({"role": "user", "content": "For a whole weekend?"})

for block in reply.content:
    if block.type == "text":
        print(block.text)
```

Creating the helper, here for Claude Opus 5.6, sends no request. The first `thread.send` creates the thread, and the second continues it. The reply's `content` blocks are read as in any message, so the shop's display code stays unchanged.